Some apps open your login page, and the Sign in with Claude beta flow starts there. Only a single-use code may travel from page to app, through a redirect to a registered URI received on the device; matching is exact, though a local URI's port may vary. The app supplies `state` and a code challenge up front, verifies `state` on return, and uses its verifier to redeem the code. An HTTPS URI that lands in a browser instead should have its server drop the code and redirect to an error page. This makes your page the app's OAuth server under RFC 8252.